The Setup window's firewall allowlist for the built-in Microsoft 365 connector grew in Claude Desktop v18.57950.1 (2026-12-08), a change for third-party (3P) deployments. It came to include `*.svc.ms` and the SharePoint domains of the organization's cloud, which are where file content comes from. Administrators were told to export the list again and add the new rows to their firewall or proxy.